Luis keeps a spreadsheet of connector names that his retail company's staff have asked for in its Claude Enterprise organization. When he goes to refuse one through the Claude API, he is unsure what to put in the URL.

The Deny Connector Request endpoint, `POST /v1/organizations/connector_requests/{directory_connector_id}/deny`, takes the ID of the connector's listing in the connector directory. That ID starts with `mcpd_`. It is the same value as `directory_connector.id` on a Connector Request (the members' gathered requests for one connector) and on a Connector Request Block (which stops members from asking). Luis adds a column for that ID.

His calls carry `anthropic-beta: ce-connectors-2026-09-16` and an Admin API key with the `write:connector_requests` scope. The Connectors API is in beta, for Claude Enterprise organizations only, and unavailable to Claude Platform (Claude Console) organizations or with HIPAA readiness enabled.